**Q: Is it true a large professional services firm went live on Athena Intelligence in about two months?**

That's correct. Anthropic's case study on Athena Intelligence reports that a leading global professional services firm went to production in eight weeks, and did so across multiple practice areas. The firm isn't named. A technology lead there is quoted as saying, "Athena's not a tool anymore." Eight weeks falls at the upper end of the 4–8 week range that the case study gives for Athena's production deployments with Claude, against a 6–12 month industry standard for traditional enterprise AI deployments.